**Alpha Channel Masks in Zoom Windows Meeting SDK Raw Video**

Raw video capture gives an application the video frames of a Zoom meeting as YUV420 (I420) data. The Zoom plugin for Claude, a partner-built plugin in Anthropic's knowledge-work-plugins repository, includes a guide to raw capture with the Windows Meeting SDK. The guide states that it is based on Zoom Windows Meeting SDK v6.7.2.26830.

One feature it covers is alpha channel mode, which a meeting host with a raw streaming token can enable. In this mode a frame can carry an alpha buffer, a grayscale mask that separates the person from the surroundings. A value of 255, white, marks the foreground, meaning the participant's body. A value of 0, black, marks the background that is to be removed. The gray values between them serve for edge blending.

The guide names four uses for the mask:

1. Custom virtual backgrounds, where a custom scene replaces what is behind the participant.
2. Mixed reality, where participants are rendered in 3D virtual environments.
3. A green screen alternative, which removes the background with no physical green screen.
4. Video compositing, where participants are layered over other content.

The mask is read from the frame object passed to `onRawDataFrameReceived`, through `GetAlphaBuffer()` and `GetAlphaBufferLen()`. That callback comes with a warning, which the guide quotes from official documentation: "Do not perform heavy operations from within the raw data callbacks." Doing so "may cause delayed or lost data." As examples of work to keep out, the guide shows H.264 encoding, which blocks the callback, and saving to the network, which is too slow.